Before pushing a migration repository, Rafael wonders whether the local secrets file in his analysis folder could ever have been committed.

The Code Modernization plugin for Claude Code covers this in the secrets hygiene step of its `modernize-status` command. It checks that `analysis/.gitignore` exists and covers `SECRETS.local.md` and `*.local.patch`, using `git check-ignore` in a git repo. If `SECRETS.local.md` exists, two more checks follow:

```
git ls-files --error-unmatch
git log --all --oneline -- <path>
```

The first should fail, which confirms that the file is not tracked. The second should be empty, which confirms that it was never committed. If either check does not come out that way, the command tells Claude to say so prominently and to recommend rotation and history scrubbing.